Halfway through a wedding photographer's batch of posts, the design service refuses further requests even though the run was planned carefully. The social-content-engine skill in Anthropic's small-business plugin covers the case where the Canva quota is hit despite budgeting. Claude is told to stop rather than loop on retries, surface the progress made so far, and ask the owner which of three routes to take: drop to single candidates (one design per row instead of the default 3), pause an hour, or move on to captions with what is already done. The skill's gotchas file shows why looping is the wrong response: in its bad example, `RATE_LIMIT_EXCEEDED` arrives on post 5, the run loops on retry, and the owner is blocked.